# Decision guide: schema form and schema loading for Claude Agent SDK custom tools

A custom tool's input schema declares the arguments Claude can send. Two choices concern it: how the schema is written, and when Claude sees it.

## Which schema form in Python?

- **Every argument is mandatory.** A simple dict such as `{"latitude": float, "longitude": float}` works with the `@tool` decorator.
- **The schema should be typed and have optional keys.** Use a TypedDict class.
- **An argument is optional and limited to a range.** Use a full JSON Schema:

```python
{
    "type": "object",
    "properties": {
        "latitude": {"type": "number"},
        "longitude": {"type": "number"},
        "hours": {
            "type": "integer",
            "minimum": 1,
            "maximum": 24,
            "description": "How many hours of forecast to return",
        },
    },
    "required": ["latitude", "longitude"],
}
```

Only the two coordinates are named in `required`, so Claude can omit `hours`, which is an integer from 1 to 24.

## When should Claude see the full schema?

Custom tools are served by an in-process MCP server, and tool search governs how these SDK MCP tools are loaded.

- **On demand.** Leave tool search on, which is the default. The tools are deferred: Claude sees their names in a compact list and loads a full schema as needed.
- **From the start, in TypeScript.** Pass `alwaysLoad: true` in the `extras` argument of `tool()` or in the options of `createSdkMcpServer()`. The full schema then stays in the initial prompt instead of being deferred.
- **With tool search disabled.** Every tool in the server's `tools` array consumes context window space on each turn.